After adding automatic retries on another model, the developer of a newsletter generator deleted her refusal handling. Soon a half-finished article was queued for sending.

She had enabled server-side fallback for `claude-opus-5-6` on the Claude API. This beta feature (header `server-side-fallback-2026-07-01`) retries a refused request on another model inside the same call, but a refusal is still possible. A stream whose stop reason is `refusal` was answered by no model, and its text should be discarded.

In the Python SDK, the stop reason is on the `message_delta` event:

```python
parts = []
for event in stream:  # client.beta.messages.create(..., stream=True)
    if event.type == "content_block_delta" and event.delta.type == "text_delta":
        parts.append(event.delta.text)
    elif event.type == "message_delta" and event.delta.stop_reason == "refusal":
        parts.clear()
```

A `fallback` block partway through is no reason to clear anything, since the fallback model continues from the text already streamed.